**How do I detect a Bundle on our Slack defaults in Python? I'm filtering targets for a `slack_default` type.**

```python
client = anthropic.Anthropic()

targets = client.beta.organization.claude_tag.bundles.targets.list(
    "capp_011CZkZjLP1cWxj5EtMmdgbq"
)

for target in targets:
    print(f"{target.id}: {target.type}")
```

That filter won't match anything. In the Claude Tag API (beta, for Claude Enterprise organizations only), a Bundle is a named set of access such as connectors and repositories, and its targets are its attachments to channels and workspaces. The loop prints `slack_channel` and `slack_workspace` targets. The `slack_default` type appears in a channel's `sources`, where it marks a setting that comes from your Slack defaults, the organization-wide values set in claude.ai. To learn whether a Bundle is attached to those defaults, check claude.ai.